**Q: Claude in PowerPoint just threw a 500 halfway through my deck edits. Did I break something? We use LiteLLM, if that matters.**

The failure happened on the server side. In the Claude for M365 add-ins on a third-party platform, a 500 or other server error means your organization's LLM gateway or the cloud provider hit an internal error. Try the request again, and contact your IT admin if it keeps happening.

Whoever runs the gateway should check its logs for errors from the upstream provider, meaning the service the gateway forwards your requests to. For LiteLLM, an example command is:

```
docker logs litellm
```